A retired teacher living outside the United States read that Amazon's upcoming product would use Anthropic's AI, and she asked her grandson when she might be able to try it.

He looked up Anthropic's announcement that Claude models help power Alexa+. At the time of that announcement, Anthropic said Alexa+ would "start rolling out in the U.S. in the next few weeks, becoming more widely available in the coming months." The plan had two stages: a U.S. start within weeks of the announcement, then wider availability over the months that followed.

He explained to her that the first stage covered the U.S., and that both time frames were counted from the day Anthropic announced the news. The statement described what was planned then, with broader availability expected after the U.S. rollout began.